# Two kinds of calls, two workspace rules: credentials when offering EFS

A company that offers Enterprise Frontier Safeguards (EFS) to its customers on Claude Platform makes two kinds of calls, and they treat workspaces in opposite ways.

**Onboarding calls** are the user profile calls and eligibility list calls that onboard a customer. They are flexible about the workspace: a credential for any workspace will do, provided that the workspace belongs to the organization that carries the customers' traffic. Two credentials are meant for them. A person working on their own machine uses CLI sign-in. A workload uses a Workload Identity Federation token that has the `workspace:developer` scope.

**Messages API requests** are strict. Each one travels through the workspace that its credential acts on. Picking the wrong workspace does not necessarily produce an error, because the request can succeed without EFS.

| | Onboarding calls | Messages API requests |
| --- | --- | --- |
| Workspace that works | Any workspace in the customer-traffic organization | The one intended for that traffic |
| Effect of a different workspace in that organization | The call works | The request can succeed without EFS |

How the workspace of a Messages API request gets selected varies with the credential:

* A Developer API key for one workspace needs no extra selection, since the key's scope sets the workspace.
* A credential that is valid for more than one workspace names its choice in the `anthropic-workspace-id` header.
* A federation token whose federation rule covers more than one workspace gets its workspace from `workspace_id`, set in the federation token exchange.

A team whose onboarding job runs correctly has therefore learned nothing yet about whether its Messages API traffic reaches the EFS workspace. That needs its own check.